Setting up a channel is the step that gives a Slack channel its `slch_` ID in the Claude Tag API, which manages Claude's Slack settings and is in beta for Claude Enterprise organizations only. The step is called for when listing channels by Slack's workspace and channel IDs returns an empty list. A Slack Enterprise Grid adds one check beforehand: look for the channel under the Grid's ID first.